Sofia juggles several tasks at once, and one of her Claude Code sessions has finished a bug fix. She wants Claude to keep working on the resulting pull request, which Claude Code calls a watch, but the reply includes `this session runs in the background` and no watch begins.

A session running in the background keeps a watch from starting, so retyping the command there won't help. Sofia opens a new terminal in the checkout that holds the branch, since the pull request's branch must be checked out in the session, and starts Claude Code from her shell:

```
claude
```

At the Claude Code prompt of that new session, she types `/steward`, including any base branch she named earlier. `/steward` starts a watch on a pull request that's already open, without a second review.